"The plan" is the first part of the Claude Academy course "Deploying Claude Enterprise with confidence". It holds three lessons, listed in this order: "Five decisions and the frame", "Owners and intake" and "Prerequisites". After these three lessons, the course continues with its second part, Structure & Identity, which starts with the lesson "One organization or many".